pricing-and-proposal-options is the component of Automations.app's Proposal & eSign Proposals plugin that deals with the commercial parts of a proposal. According to the plugin's listing in the Claude marketplace, it builds four things for proposals: quote tables, commercial options, milestone invoices and assumptions.